**Side by side: plugin route and manual route in Claude for commerce**

A marketplace for used cameras wants a merchant agent for its sellers and a shopping agent for buyers. Claude for commerce, the open-source blueprint from Anthropic that implements both, offers two ways to fit the reference to the marketplace's systems.

**Route A: the Claude Code plugin.** Work is organised around four commands, one per need.

| Need | Command |
| --- | --- |
| Start a new agent | `/scaffold-commerce-agent` |
| Add one more flow | `/add-commerce-flow` |
| Build an eval suite | `/author-commerce-evals` |
| Examine an agent you already run | `/review-commerce-agent` |

Between them they take a team from nothing to a tested agent. On the testing side, `/author-commerce-evals` delivers a runner, a replay gate for continuous integration (CI), and first cases based on the marketplace's own camera catalog.

**Route B: by hand.** The developers do three things themselves:

1. Implement the shopping or merchant backend interface, the layer through which an agent reaches their services.
2. Turn off absent systems with the configuration flags. The tools and prompt lines for those systems then drop out.
3. Set the brand name, assistant name, and voice.

Step 1 can begin modestly. For a pilot, working search and product details suffice, with stubs standing in for the rest.

**Shared caveat.** On either route the blueprint is a reference implementation that the marketplace forks and adapts. It is neither a supported product nor a hosted service.